Seeing which workspaces belong to a federation rule in the Claude API takes a `GET` request to `/v1/organizations/federation_rules/{federation_rule_id}/workspaces`, with the rule's ID filled into the path. Only an OAuth access token holding the `org:admin` scope authorizes the call; an Admin API key does not. Among the beta organization endpoints, this one is named List Federation Rule Workspaces.